An architecture diagram at a campground reservation service has a footnote: "our own encryption key is attached, so Anthropic staff views are logged." A developer updating the diagram can't find any evidence for the second half.

The footnote is an assumption. On Claude Platform, attaching a customer-managed encryption key (CMEK) can turn on Access Transparency, the capability that records human access by Anthropic personnel as `anthropic_access` events in the Compliance API Activity Feed. For an organization that already has a key attached, however, Access Transparency might not be on.

A quiet feed doesn't settle the matter, since no events could mean that nobody viewed anything or that the feature is off. The way to check is to contact the organization's Anthropic account representative. The developer marks the footnote as unconfirmed until the reply arrives.